**Where do I find the reason my runner didn't start? The log file has nothing**

*I passed `--log-file` to my Claude Code self-hosted runner so I'd have everything in one place. It exited right at startup and the file doesn't explain it. Where else should I look?*

Check the terminal or your container logs. The line explaining a failed start can be found in the runner's standard output and standard error, in your platform's container logs, or in the file set with `--log-file`. However, the runner prints an `error:` line before it opens the log file, so that kind of line has to be found in the terminal or container logs.

Most log lines start with a timestamp and `[self-hosted-runner]`, so a `[runner:fatal]` marker may appear after that prefix. Self-hosted environments are in public beta on Team and Enterprise plans.